**Q: `API key is invalid.` from the Compliance API. Did Anthropic or an admin turn my key off?**

That message points somewhere else. A disabled or deleted key returns `API key has been deactivated.` instead. `API key is invalid.` is a 401 `authentication_error` meaning that the value your request sent doesn't match any usable key. One way this happens is that the secret was cut short or changed when it was stored.

Compare two things: the value your client actually sends, and the secret you saved when the key was created. If they differ, correct what the client sends. If the saved copy is the wrong one, create a new key, because the full secret is shown only once.